An observability engineer wants his monitoring system to report whether the gateway in front of the Claude Code runners is up. He opened port 8081 in the firewall, yet his probes still can't reach it.

The Claude Code self-hosted Agent Proxy (public beta) has an optional health listener on port 8081. To reach it from monitoring or probes, he must also set an environment variable in the unit that runs the proxy:

```
SELF_HOSTED_AGENT_PROXY_HEALTH_ADDR=:8081
```

The value is `:8081`, with the leading colon. The firewall rule for the port should stay narrow, admitting only his monitoring, his probes, and load balancer health checks. The health listener is separate from the listener that runners connect to, which uses port 8443 in the examples.